A pharmacy chain's refill-reminder agent was set up last spring by clicking through the Claude Console. Its developer now copies the same name, model and prompt into `agents/refills.md`, runs `ant apply`, and finds two refill agents in the workspace.

The CLI did what it is designed to do. `ant apply`, which creates and updates Claude API resources from repository files, manages only the resources recorded in its lockfile, `claude-lock.json`. It cannot adopt an agent made in the Console or with `ant beta:agents create`, however closely the file matches. Because the lockfile had no entry for `agents/refills.md`, the command planned a create and produced a second agent, leaving the original untouched.

Reading the plan catches this before approval: a `create` row for an agent that already exists means a duplicate is coming. `ant apply --dry-run agents/refills.md` prints the detailed plan and changes nothing.